Version three of a Claude-powered trivia-question generator was the clear winner until the developer repaired a rubric bug and re-scored everything. Now version three barely differs from the original app, and she must decide whether four rounds of work still count.

The `/claude-api hillclimb` workflow, which tunes an app in rounds against a fixed eval, sets a test for this moment. If the previous best variant is still the best after re-grading, and its lead over the baseline (the starting version) held, the loop keeps going. If the ranking flipped, or the lead collapsed to noise, the prior rounds were tuned to the wrong signal. Her case is the second kind. The recommended move is to show a before/after table of old and new grades and propose restarting the loop from baseline.